Anthropic's Claude for small business page describes its security in three parts. Security controls are independently audited to the SOC 2 Type II standard. Data is encrypted both in transit and at rest. Safeguards are built into the product and the models to protect against vulnerabilities and help keep a business and its data safe. The page points to the Trust Center for full details.